Ingrid's Model Context Protocol (MCP) server runs a multi-stage deployment and asks for approval before each stage. For simplicity, she labels every approval question `confirm`. Clients that remember having answered `confirm` never display the second one.

The MCP Tasks Extension (SEP-2663, created 2026-04-27, Final) forbids this reuse. A task lists its pending server-to-client requests by key in `inputRequests`, and each key MUST be unique over the lifetime of that task. A server MUST NOT reuse a key after a response for it has been delivered, and MUST NOT use one key for two distinct requests.

The rule guarantees that `inputResponses` sent with `tasks/update` refer to the request the client expects, removes ambiguity for clients deduplicating across polls, and lets servers ignore responses for unknown or already-satisfied requests. Ingrid switches to `confirm-staging` and `confirm-production`. The current MCP specification is authoritative over this historical record.